# Questions and Answers About the Legal-Clinic `research-start` Skill

**What is it, and where is it published?**
`research-start` is a skill of legal-clinic, the plugin titled "Claude for Law School Clinics" in Anthropic's GitHub repository anthropics/claude-for-legal. Given a legal issue, it yields a roadmap of statutes to check, case law areas to investigate, regulatory frameworks and Westlaw search terms.

**Can a student cite what it produces?**
Not as it stands. The roadmap holds leads and frameworks rather than authoritative citations, and students verify and develop everything in it themselves.

**Why automate only the beginning of research?**
According to the skill, the first phase is often the slowest and the least educational. Deciding what to research, tracking down the right statute and grasping the framework can cost students hours before real research starts. The skill supplies that starting point with a firm caveat: "None of it is verified. None of it is authoritative. All of it is a lead for the student to run down."

**What sequence is Claude told to follow?**
It reads the clinic's jurisdiction (state) and practice areas from `~/.claude/plugins/config/claude-for-legal/legal-clinic/CLAUDE.md`, frames the issue specifically, and builds the roadmap. If the student has uploaded earlier research, Claude synthesizes it and identifies gaps. The result carries a prominent "leads not authorities" header.

**Does it help with agency law, such as immigration matters?**
Where regulatory or administrative sources apply, and the skill singles out immigration, the roadmap includes them. It covers agency regulations in the CFR along with agency guidance or policy manuals, which the skill notes are often more current than the regulations. For immigration, it points to the USCIS Policy Manual and BIA precedent decisions.